`requestedSchema` is the additional parameter that a Model Context Protocol (MCP) form mode elicitation request must include under the 2026-07-28 specification. It is an object, written in a restricted subset of JSON Schema, that defines the structure of the expected response. The request itself MUST either specify `mode: "form"` or omit `mode`. Clients can use the schema to generate input forms, validate user input before sending, and give users better guidance.

```json
"requestedSchema": {
  "type": "object",
  "properties": { "name": { "type": "string" } },
  "required": ["name"]
}
```